An estate agent, Declan, finds a zip file on a forum that promises to teach Claude to draft property listings. He assumes that anything Claude lets him add has been vetted first.

The file is a Claude plugin, a package of skills, MCP connectors, commands and agents, and his assumption is only partly right. Anthropic checks the plugins listed in its directory: every version gets automated validation and a security scan. Those checks don't cover a plugin added from a marketplace URL (a Git repository of plugins) or one that a user uploads himself, so those should come only from trusted sources. Some plugin parts run code, including agents, hooks, local connectors and mods.

Since he doesn't know the forum author, Declan skips **Add > Upload plugin** and looks through the directory's plugins at claude.ai/customize/plugins instead.